**Strategic buyers and financial sponsors compared**

The buyer-list skill, found in the Investment Banking plugin of Anthropic's anthropics/financial-services repository, treats two kinds of acquirer separately when it lists who might buy a target company.

**Categories.** Strategic acquirers fall into four groups, each tied to a rationale. Direct competitors share the target's space and would gain market share (revenue synergies, eliminating a competitor, scale). Adjacent players could expand into that space from adjacent markets (product extension, cross-sell, new market entry). Vertical integrators are customers or suppliers able to integrate vertically (supply chain control, margin capture, strategic lock-in). Platform builders are large companies using M&A to build a platform in the space (tuck-in acquisition, filling a capability gap).

Private-equity and financial buyers, called sponsors, fall into three groups. Platform investors want a new platform in the sector and are screened on fund size, sector focus and deal size range. Add-on buyers have a portfolio company that could take the target as a bolt-on, and the skill asks for that company and the synergy rationale to be identified. Growth equity suits earlier-stage or high-growth targets, with the minority versus majority preference noted.

**Assessment columns.**

| Strategic buyer table | Sponsor table |
|---|---|
| Buyer | Sponsor |
| Sector | Fund Size |
| Revenue | Sector Focus |
| Strategic Fit (High/Med/Low) | Portfolio Overlap |
| Financial Capacity | Recent Activity |
| M&A Track Record (Active/Moderate/None) | Priority (A/B/C) |
| Likelihood | |
| Priority (A/B/C) | |

The strategic table has eight columns and the sponsor table six. Both end in the same A/B/C priority grade.